**Q: Are the product photos in the commerce-agents retail demo free to use, or do I owe someone credit?**

In the retail example of the anthropics/commerce-agents GitHub repository, every image in `examples/retail/storefront-web/public/products/` is either dedicated to the public domain under CC0 1.0 or is a public-domain work. CC0 requires no attribution. The directory still includes an `IMAGE-CREDITS.md` file, which lists each image's source for provenance. Its table gives the file, the fictional product, the source, the creator where one is named, and the license. For example, `AR-1002.webp` comes from flickr, by Rawpixel Ltd, under CC0 1.0, while `AR-2108.webp` is a public-domain 1880s print from the Library of Congress.